Community gardeners reserve plots through a small web app, and its maintainer wants a "log in with your Claude account" button. He assumed one redirect would do it and wants to know what the server really owes each click.

Sign in with Claude, a beta feature of Claude Platform whose behavior can change, has the back end perform five steps every time a user clicks the button:

1. Redirect the browser to `auth.claude.com` with a code challenge, the hash of a secret verifier used in Proof Key for Code Exchange (PKCE).
2. When the browser delivers the callback after the user approves, check `state` and `iss`.
3. Send the code and the code verifier to `auth.claude.com`, which replies with the ID token.
4. Validate that ID token.
5. Create an account for the gardener, or link an existing one.

Only step 3 is a call from the server to `auth.claude.com`.